Priya plans engineering work for a team that ships a connector built on the Model Context Protocol (MCP). She has been checking the specification repository at random intervals, hoping to notice a new version before customers ask about it, and she wants fixed dates she can put on a calendar instead.

MCP specification releases follow a regular schedule. A new release is published every six months, generally on the last Tuesday of March and the last Tuesday of September. The word "generally" matters, so Priya treats those Tuesdays as the expected pattern and confirms each exact date when it is announced.

Each specification version is named by its release date in `YYYY-MM-DD` format. When her team's documentation says which MCP version the connector supports, the version string itself tells readers the year, month and day that version was released.